**Q: I see two skills in the cwc-makers plugin, `/m5-onboard` and `/cardputer-buddy`, and I can't tell them apart. When does each one matter?**

They cover different stages of working with the M5Stack Cardputer-Adv in Claude Code. `/m5-onboard` is the full provisioning playbook, meaning the procedure for getting the device set up: detect, flash, install, and every gotcha along the way.

`/cardputer-buddy` is for iterating on apps after onboarding. It covers push, tail and REPL (a read-eval-print loop, an interactive code prompt).

For a first setup, the intended entry point of cwc-makers is the `/maker-setup` slash command. Claude triggers both skills automatically when they are relevant, and you can also invoke them by name.